An integration that wants Remote.com to send it events subscribes through `POST /v1/webhook-callbacks`, builds a receiver for the incoming webhooks, and checks the `X-Remote-Signature` HMAC to verify them. Each of these steps falls within the scope of one skill in the Remote.com plugin from the Claude marketplace, which is named `remote-api-webhooks`.